**Q: The Slack thread gives me a progress note and a final report, but I want to see everything the agent did along the way. Do I have to add my own logging?**

Not to see the trace. Each mention of the Claude Cookbook Slack data analyst bot (Python, recipe published April 8, 2026) creates a Claude Managed Agents session. You can open that session in the Console under Sessions to watch the full trace.

Matching a session to a Slack conversation is straightforward, because the bot labels each one in its beta `client.beta.sessions.create` call. The title comes from the user's question, limited to printable characters and cut to 80 characters. The metadata holds `slack_channel` and `slack_thread_ts`, the channel and thread where the mention occurred.